**`created_at` and `updated_at` on a compliance role**

`created_at` and `updated_at` are the timestamp fields of each role in the List Compliance Roles response of the Claude Compliance API. `created_at` records when the role was created, and `updated_at` records when it was last updated. Each is a date-time string in RFC 3339 format, and either field can be null.

```json
"created_at": "2025-03-12T18:22:41.123456Z",
"updated_at": "2025-03-14T09:05:17.456789Z"
```